Following a customer-managed encryption key (CMEK) setup on Claude Platform on AWS from sign-in to attachment shows which IAM action each step needs. Getting into the Claude Console depends on `aws-external-anthropic:AssumeConsole`. Adding the key calls for `aws-external-anthropic:RegisterKey`, while seeing keys takes both `aws-external-anthropic:ListKeys` and `aws-external-anthropic:GetKey`. The final attachment needs one of `aws-external-anthropic:UpdateWorkspace` or `aws-external-anthropic:CreateWorkspace`, and the same principal must also hold `kms:DescribeKey`, `kms:Encrypt`, and `kms:Decrypt` on that key.